Anthropic verifies the identity of some plugin developers, and plugins that come from those developers are called verified plugins in the Claude marketplace. The label appears on a listing in the developer tier field as "Verified." One plugin that carries this tier turns a user's numbers into line graphs, bars or stacked bars; it is made by Pagespool and named Graph Maker.